# Code review: a cost-per-request script for the Claude Enterprise cost report

The Python snippet below reads `body`, a parsed response from the legacy endpoint `GET /v1/organizations/analytics/cost_report` (Claude Enterprise plan, `read:analytics` scope). The request grouped by `cost_type` and `token_type`.

```python
for bucket in body["data"]:
    for row in bucket["results"]:
        dollars = row["list_amount"]
        print(row["token_type"].upper(), dollars / row["requests"])
```

**Wrong amount, type and unit.** `list_amount` is the list price before discount. The post-discount, pre-credit figure is `amount`. Both are strings in fractional cents, so parse them and divide by 100 for dollars. `currency` is currently always `"USD"`.

**`requests` is null here.** The count has no per-component attribution, so it is null whenever `group_by` includes `cost_type` or `token_type`. Take it from the ungrouped response. For sandbox or code-execution events it counts execution spans instead of HTTP requests, and those rows surface with `product: null`.

**`token_type` can be null.** Grouping by `cost_type` labels rows `code_execution`, `tokens` or `web_search`; without that grouping the field is null and `amount` is the combined total. `token_type` has a value only when `group_by[]=token_type` is set and `cost_type=tokens`. Its values are `uncached_input_tokens`, `output_tokens`, `cache_read_input_tokens`, `cache_creation.ephemeral_5m_input_tokens` and `cache_creation.ephemeral_1h_input_tokens`. A `web_search` row would crash the `.upper()` call.

The revised version drops the division and handles nulls:

```python
from decimal import Decimal

for bucket in body["data"]:
    for row in bucket["results"]:
        dollars = Decimal(row["amount"]) / 100
        label = row["token_type"] or row["cost_type"]
        print(bucket["starting_at"], label, dollars)
```

If this script is a new integration, it should target `GET /v1/organizations/analytics/cost` instead.